**Q: I'm new to all this. I'd love Claude to write up one of our meetings as a Zoom Doc, and I assumed the doc creation tool would just go and grab the meeting details on its own. Is that how it works?**

No, the zoom-mcp skill in the partner-built Zoom plugin (in Anthropic's knowledge-work-plugins repository) splits the job into two steps. Step 1 is gathering the source content. When that content comes from a meeting, the skill says to use the current Zoom MCP retrieval tools first, and its example calls `search_meetings` and then `get_meeting_assets`. Step 2 is creating the document with `create_file_with_content` on the `zoom-docs-mcp` server, passing a file name and the content. The meeting tools are called for only when the source is meeting content.